**Q: The stable and beta code in the Anthropic C# SDK is heavily duplicated. Surely the preferred cleanup is a common base class, or one unified model for both?**

That approach is ruled out. The repository's CLAUDE.md says the stable and beta public API types stay separate, with no shared base types or unified models, so that the two surfaces can evolve independently.

What it does favor is sharing the *logic* through an internal helper, which it says beats maintaining parallel copies. `StreamedToolInput` is the example: this internal helper in `Anthropic.Core` shares logic for the aggregators, `MessageContentAggregator` and `BetaMessageContentAggregator`. To reduce duplication, move the common behavior into an internal helper that both sides use, and leave the public types distinct.